**An approval succeeded, but did the tool run?**

A 200 response to a tool confirmation proves little in Claude Managed Agents (beta): confirmations that come too late for a workflow run's thread get 200 as well, so the tool may never have run. Late tool results can fail visibly, with a 400. When that happens during a run (one execution of an agent-written, multi-agent program), look the call's thread up in the session's thread list, and drop the result if the thread's status is `terminated`.